**`headers:` on a Claude apps gateway upstream**

The `headers:` key goes on one entry under `upstreams` in `gateway.yaml`, the Claude apps gateway's configuration file. An upstream is a destination for inference, such as Amazon Bedrock or the Anthropic API. The key adds fixed headers to the requests the gateway sends to that upstream alone. It suits deployments where your own proxy sits in front of the provider and routes or attributes traffic by a header. Unless the proxy strips them, the headers travel on to the provider. Every gateway replica needs Claude Code v2.1.277 or later.